**Q: I'm new to writing plugins. When the command-development skill says a marketplace command should be "forgiving" and "helpful", what does that actually ask of me?**

Both words are Distribution Design principles in `marketplace-considerations.md`, a reference in the plugin-dev plugin's command-development skill (anthropics/claude-plugins-official), and each has a short definition. Forgiving means the Claude Code slash command anticipates and handles user mistakes. Helpful covers three things: clear errors, good defaults and excellent documentation. The same reference shows what a clear error can look like: its dependency-checking example names the missing tools, lists where to install git, jq and node, and tells the user to install them and try again.